Chartography, a chart-reading benchmark, gave these results at `low` effort in Anthropic's runs. Claude Opus 5.5 scored 68.7 for about $0.03 USD a chart. Claude Fable 5.1 scored 62.5 for $0.15 USD, and Claude Opus 5 scored 49 for $0.16 USD. At `high`, its default effort, Claude Fable 5.1 running alone averaged 80.0 over three runs.